Developers who would rather not upload skills to a workspace or list them on the agent can commit them to their code base. Place them under `.claude/skills` at the root of a GitHub repository, and Claude Managed Agents (beta) offers them to the agent after scanning that directory at session start. The agent's `skills` array, spelled `Skills` in C# and Go, remains the other route. Repository skills load unreviewed, so pick a trusted repository. The mechanism that starts the scan is the `github_repository` resource mounted on the session.